# Incident Review: Lost Notes in a Homemade Claude Memory Handler

This hypothetical review concerns a build-monitoring agent that used the Claude API memory tool (`memory_20250818`). The tool is client-side, so the team's handler ran each requested command against files under `/memories`. The handler passed commands straight to filesystem calls, and three defects surfaced.

## Defect 1: a rename replaced a file

```json
{
  "command": "rename",
  "old_path": "/memories/draft.txt",
  "new_path": "/memories/final.txt"
}
```

`final.txt` already existed and was overwritten. The author had reused the overwrite policy chosen for `create`. That policy is acceptable for `create`: the reference behavior is `"Error: File {path} already exists"`, but replacing the file is valid, and the tool description's phrase "creates or overwrites" means that such calls should be expected. A `rename` should never overwrite. The fix returns `"Error: The destination {new_path} already exists"`.

## Defect 2: the root was deletable

A staging test sent `delete` with `"path": "/memories"` and emptied the store. Recursive removal is correct for subdirectories, since `delete` takes a directory along with all of its contents. The root is the exception. Claude's tool description states that `/memories` itself cannot be deleted or renamed, so the handler now rejects the root as the `path` of `delete` and as the `old_path` of `rename`.

## Defect 3: text edits crashed on folders

`str_replace` and `insert` raised exceptions when given `/memories/builds`, a directory. Both should reply with a "file does not exist" error. A `rename` of that directory remains allowed.

## Root cause

The team expected the platform to filter risky requests. Because the application carries out every file operation, building the safeguards is the developer's job.